The breakdown-diagnosis skill in the Claude for Manufacturing plugin tells Claude to print every document it produces in the reply, in full. Saving an additional copy as Word or Excel is fine, though never as `.txt`, but a file in place of the reply is not acceptable, because a document only on disk has been neither seen nor checked. A record passed to another skill is saved and summarised, never pasted as raw YAML. The name on an approval is asked for and never taken from the account.